Noor is reviewing a colleague's Model Context Protocol (MCP) server. It hands the client a prompt and a weather lookup tool for the LLM, but it says nothing about how the model should use that tool. She asks whether something is missing.

The setting is `toolChoice`, an optional parameter of `sampling/createMessage` that controls how the model uses tools. When it is left out, the default is `{ mode: "auto" }`, so omitting it equals sending:

```json
"toolChoice": { "mode": "auto" }
```

Sending the field has a condition. The client MUST return an error if `toolChoice` is provided but `ClientCapabilities.sampling.tools` is not declared. The same rule covers the `tools` parameter, so the server needs that capability check either way. Sampling is deprecated as of protocol version 2026-07-28 (SEP-2577) and stays in the specification for at least twelve months.